**Where gaps in supplier bids are governed**

Supplier bids can arrive incomplete, and two skills in Anthropic's claude-for-manufacturing plugin have to act on them anyway. One compares returned bids side by side: `supplier-quote-request`, at step 12. The other turns an awarded bid into an outside-processing line on a quote: `quote-build`. What each skill does when a price, currency, decision or other value is absent is written down in one shared document, the supplier-bid contract, kept in the claude-plugins-official repository on GitHub.